**Projects created from an RFCs folder**

A project in Claude Cowork can be created from the folder where a team keeps its RFCs, the written design proposals that go to review. Creating the project from that folder keeps three things attached: the RFC template, the review checklist and the team's writing conventions. This step goes along with setting a working folder for the design doc being written.